**Less parsing and guessing for hosts**

Hosts on the TypeScript Claude Agent SDK got structured values in place of text parsing and inference with release 0.3.292. Listing agents without parsing text became possible through typed `sections` and `notes` in the `ListAgents` `tool_use_result`. Inference from raw SendMessage input was replaced by `recipient_kind` and an always-boolean top-level `approve` on `tool_use` inputs in assistant messages. The time each notification reached the session, and the time the queue was read, appeared in `ReadNotifications` output as the optional `arrived_at` and `read_at`.